An organization running Claude Desktop on third-party (3P), meaning Claude Desktop pointed at its own inference provider, can't use every Claude model on Google Cloud's Agent Platform without opening prompts and responses to Anthropic. For certain models, that access, known as data sharing, is mandatory. The requirement is lifted only when the Google Cloud project has approval to use those models with zero data retention. Claude Opus 5.6 is an example of a model under this rule.